**Checklist before turning on dynamic workflows in production**

Dynamic workflows in Claude Managed Agents are in beta and need the header `managed-agents-2026-04-01`. The feature lets an agent write a workflow, a program that runs many agents, and the server executes it as a workflow run whose agents work in session threads.

- [ ] **Concurrency is an estimate, not a constant.** A run keeps up to 64 threads working at once and creates no more until one finishes. The API doesn't guarantee 64, so nothing should depend on it. These threads are exempt from the session's child-thread limit.
- [ ] **Messages API limits have headroom.** A run's model requests share your organization's Messages API rate limits with your other traffic, for whichever model each thread uses. Leave space for a run, or request higher limits.
- [ ] **The budget allows for overshoot.** At the session's budget all open runs pause, yet each thread completes the model request it has begun. A run can exceed the budget by one request per working thread.
- [ ] **Both budget states are handled.** Expect `idle` with `budget_reached`, or `requires_action` when a tool call is waiting too.
- [ ] **The per-minute limit has a handler.** The server limits what all of an organization's sessions do each minute. A thread that meets the limit stops, and its own stream gets a `session.error` whose message names a rate limit. Wait a minute before asking the agent to continue. With async tools, a tool call that meets the limit is retried by the server instead.
- [ ] **Labels fit.** A run's or phase's `name` is shortened to 64 characters and its `description` to 256, so size display fields accordingly.